**Remove Slack Channel with curl**

The Claude API's beta Remove Slack Channel endpoint permanently removes a channel from Claude Tag. In curl, with `$ID` holding the channel's `slch_` identifier, the call looks like this:

```bash
curl https://api.anthropic.com/v1/organizations/claude_tag/slack_channels/$ID \
    -X DELETE \
    -H 'anthropic-version: 2026-10-21' \
    -H 'anthropic-beta: experimental-claude-tag-2026-10-21' \
    -H "Authorization: Bearer $ANTHROPIC_API_KEY"
```

The `anthropic-version` and `anthropic-beta` headers appear in the example, but both are optional. The API key is sent as a bearer token.